Does it matter who manages the service when a team on Google Cloud wants to count a Claude prompt's tokens before sending it? For model coverage it does not. Messages API prompts can be counted for all models under either arrangement. The first is named Claude Models on Google Cloud (Google managed), the second is Claude Models on Google Cloud (Anthropic managed), and token counting is listed as available on both.